**Reference: stopping and cleaning up an old beta MCP tunnel by deployment tool**

When a Claude Enterprise MCP tunnel marked "This is a beta tunnel" has been replaced and its connectors removed, each of its installs is stopped. The method depends on the deployment tool. The commands use the default name, `mcp-tunnel`; an install with another name uses its own.

All Kubernetes installs scale to zero and wait for the pods to be deleted. This form, without `helm uninstall`, suits Argo CD and `kubectl apply`:

```bash
kubectl -n mcp-tunnel scale deployment/mcp-tunnel --replicas=0
kubectl -n mcp-tunnel wait --for=delete pod --timeout=330s \
  -l app.kubernetes.io/instance=mcp-tunnel,app.kubernetes.io/component=gateway
```

| Tool | How to stop and remove the install |
| --- | --- |
| Helm | Run the commands with `&& helm uninstall mcp-tunnel -n mcp-tunnel` appended to the wait. |
| Argo CD | Turn off automated sync, run the commands, and delete the install's Application after the pods are gone. |
| `kubectl apply` | Run the commands, and then delete the resources in the install's manifests from the cluster. |
| Docker Compose | Run `docker compose down` in the old directory, and then remove the renewal job from the host's schedule. |

Argo CD users should never point the old install at chart 3, since nothing blocks it from replacing that install. The same is true of `helm template`.

Credentials are deleted after the tunnel is archived. On Helm, remove the old Secret, which defaults to `mcp-tunnel` in the namespace `mcp-tunnel`. On Docker Compose, remove the old `data/` directory by its full path. None of these commands should name `mcp-tunnel-3`, the replacement install.